`client.Beta.Sessions.Resources.Update` rotates the authorization token of a GitHub repository mounted on an existing Claude Managed Agents session. In the Go SDK, the ID of the repository resource is the positional argument, while the session ID is set as `SessionID` in `anthropic.BetaSessionResourceUpdateParams`. The new token is a plain string in `AuthorizationToken`. The resource ID can be obtained from `client.Beta.Sessions.Resources.List`.

```go
_, err = client.Beta.Sessions.Resources.Update(ctx, repoResourceID, anthropic.BetaSessionResourceUpdateParams{
    SessionID:          session.ID,
    AuthorizationToken: "ghp_your_new_github_token",
})
```